`organization_id` is a query parameter on List Connectors (`GET /v1/organizations/connectors`) in the beta Claude Connectors API for Claude Enterprise organizations. It takes a UUID or an `org_`-prefixed ID and lets a `read:compliance_org_data` or `read:org_audit` key created for all of a parent organization's linked organizations read a child of that parent. A value in neither format returns 400. An organization that is not a child of the key's parent, or where the Connectors API is unavailable, returns 404. Other keys may pass only their own organization's ID, and any other returns 404. A key with no organization of its own must always pass it.